# Self-test: display options, streamed tool inputs and new latency features on Claude Platform

**Q1. A Claude API request has thinking on. What can stream while the model thinks?**
The `display` field on the thinking configuration picks among three kinds of output: a readable summary, short progress notes from between tool calls, or nothing readable. Accepted values and defaults differ from model to model.

**Q2. A developer builds a dashboard for a research agent that makes many tool calls. Which kind fits, and what is the catch?**
Progress notes are the option for an agent UI. The catch is that only some models write them.

**Q3. The agent drafts a long email as input to a user-defined `send_email` tool. Can the draft be shown before it is complete?**
Yes. Eager input streaming (fine-grained tool streaming) on user-defined tools lets the application display a long input while the model is still writing it.

**Q4. May the application send that email from the partial input?**
No. Anything done with early input should be reversible, and a sent email cannot be taken back. The input can also arrive as invalid JSON, a case that the application has to handle before it runs the tool.

**Q5. A teammate spots an unfamiliar setting in the release notes. What makes it worth a latency test?**
It qualifies if it might reduce the number of calls, time to first token (TTFT), output tokens or time outside the model, or if it might speed up output. Such candidates turn up in the features overview and in release-note entries dated since the release of the model currently in use. Each one must go through an eval before adoption.